Resilience Rituals make up page 3 of the Adversity Playbook, the output of the Adversity Response Planning skill in Anthropic's Bio-Research plugin. There are four. A weekly check-in reviews what went wrong and what was learned. A monthly ensemble review updates the family of possible projects. The crisis protocol is to take 2 days to think before acting when a major setback hits. Growth tracking documents the skills developed through adversity.